Her notes say "put the token in `ANTHROPIC_AUTH_TOKEN`", but they never say where the token comes from. This developer built the seating-chart agent for a concert venue, and she wants to halt it by `curl` on the venue's self-hosted Claude Managed Agents server, which uses single sign-on.

The terminal login command can supply the token. Adding `-print-env` to that command makes it print one. The command also needs to know where the server is, and two kinds of target work: the server's `https://` address, or a port forward to `127.0.0.1`.

For a pause, the token must belong to an administrator or to the agent's creator, so hers is suitable. She sets `ANTHROPIC_AUTH_TOKEN` to the printed value, unsets `ANTHROPIC_API_KEY` in the terminal that points at the server, and sends `Authorization: Bearer $ANTHROPIC_AUTH_TOKEN` with the pause request.